**Read-only volumes are incompatible with memory store paths**

A read-only volume must not be mounted at a memory store's path, such as `/mnt/memory/user-preferences`, in a Claude Managed Agents self-hosted sandbox (beta). Mounting places a directory at that location. The worker, the process that downloads stores for a session, creates each store's directory itself and fails the work item when anything already exists there. The mount therefore causes a failure and adds no protection. To guard a `read_only` store's local files, disable `bash` and omit custom tools and MCP servers that write to the filesystem.